# How to Prepare an Environment for Anthropic's brand-guidelines Skill

The brand-guidelines skill in the GitHub repository anthropics/skills styles artifacts with Anthropic's brand fonts and colors. These steps cover what to check before using it.

**1. See whether Poppins and Lora are on the system.** The skill uses system-installed copies of these two fonts when they are available, with Poppins going to headings and Lora going to body text.

**2. Decide whether to install them.** Installation is not required, because the skill works with existing system fonts. If the brand fonts are missing, it falls back automatically to Arial for headings and Georgia for body text. The skill still recommends pre-installing Poppins and Lora in the environment for best results.

**3. Review the text sizes in the artifact.** Size determines what counts as a heading. Text of 24pt and larger is treated as a heading and receives Poppins, so a line at exactly 24pt qualifies. Body text receives Lora.

**4. Know how color is applied.** The skill works with RGB values, which describe a color by its red, green and blue components, and sets them through the `RGBColor` class of python-pptx. It gives two reasons for this approach: RGB values match the brand colors precisely, and color fidelity is maintained across different systems.

Fonts and colors therefore depend on different things. The typeface that appears depends on what is installed, while the colors are specified as fixed RGB values.